At a logistics company, a new developer tests a server that should push warehouse alerts to Claude. His code runs cleanly and throws nothing, yet Claude never reacts to a single alert.

A clean run proves little with Claude Code channels, the research preview feature where an MCP server pushes events into a session. Claude Code drops events silently, returning no error to the server, in two cases: the session hasn't loaded the server as a channel, or the organization policy blocks it.

He should check both. During the research preview a custom channel isn't on the approved allowlist, so an interactive session has to load it with the development flag:

```bash
claude --dangerously-load-development-channels server:webhook
```

The flag skips the allowlist only and shouldn't be used for channels from untrusted sources. The `channelsEnabled` organization policy still applies, and Team and Enterprise organizations must explicitly enable channels.